**Remove the block first, reapply second**

Rerunning Terraform comes after the obstacle is cleared when Google Cloud refuses part of a customer-owned storage setup for Enterprise Frontier Safeguards (beta). Say the apply stops because Cloud Storage, or one of Anthropic's accounts, can't receive a grant. Allowing the accounts is the step to take. Say instead that the key or the bucket is turned down by an organization policy. Your other policies are then the thing to check. With either cause addressed, run `terraform apply` again.